**Q: I've written plenty of React. For the email-agent demo in anthropics/claude-agent-sdk-demos, where does a custom component go and what props does it get?**

Put it in `client/components/custom/`, for example as `MyComponent.tsx`. Type it with `ComponentProps`, imported from `'./ComponentRegistry'`. It receives two props: `state`, the current UI state data, and `onAction`, which triggers an action from the component.

```typescript
import React from 'react';
import type { ComponentProps } from './ComponentRegistry';

interface MyState {
  items: Array<{ id: string; name: string }>;
  count: number;
}

export const MyComponent: React.FC<ComponentProps<MyState>> = ({ state, onAction }) => {
  return (
    <div>
      <div>Count: {state.count}</div>
      {state.items.map(item => (
        <div key={item.id}>{item.name}</div>
      ))}
    </div>
  );
};
```

The type parameter `MyState` describes `state`, so this component renders `state.count` and `state.items`.